**Q: Can I change effort partway through a conversation on any Claude 5.5 model, or only Opus?**

Any Claude 5.5 model on the Claude API works, as long as it uses adaptive thinking, where the model decides how much to think and effort steers it. You append a system message with empty content and the new level, and send the beta `mid-conversation-output-config-2026-07-01`:

```json
{"role": "system", "content": [], "output_config": {"effort": "high"}}
```

There are two exceptions. The per-message form doesn't work on Haiku 5.5 with thinking turned off (`thinking: {"type": "disabled"}`), and it doesn't work on Sonnet 5.5 with `thinking: {"type": "between_tools"}`, that model's lowest thinking setting. If you plan to move effort up or down between turns on Haiku 5.5 or Sonnet 5.5, keep adaptive thinking on.